To have a payer's claims available alongside the public reference tables, the anthropics/healthcare fraud-detection skill uses a pair of `ATTACH` statements. The reference data is opened read-only with `ATTACH '<dataRoot>/data-cache/reference/<q>/reference.duckdb' AS ref (READ_ONLY);`. The payer's claims, mapped into the canonical schema, are opened with `ATTACH '<dataRoot>/data-cache/corpus.duckdb' AS corpus;`. The skill's deterministic detectors thus reach the two databases under the names `ref` and `corpus`.